**Does anyone check government data requests at Anthropic, or are they approved automatically?**

They are checked. Anthropic evaluates each government request for user information to ensure that it is legally valid. That evaluation applies request by request, so the fact that a demand comes from a government does not settle the matter.

The review fits with the rest of Anthropic's policy: information about customers or end users is disclosed only in accordance with valid legal process, for example a validly issued subpoena or warrant. The exception is an emergency that Anthropic believes may result in imminent physical harm or death, where providing the information without delay may avert it. Anthropic may also reject a request that is overly broad or vague.